**Field monitor writes to Notion. Is there a local connector process I'm supposed to install first?** I've only used MCP servers that run on my laptop.

The agent definition names a remote address and no local process. Field monitor, a Claude Managed Agents quickstart, reaches Notion through a URL-type MCP server at `https://mcp.notion.com/mcp`. Two pieces of the `agent.md` frontmatter do the wiring:

```yaml
mcp_servers:
  - name: notion
    type: url
    url: https://mcp.notion.com/mcp
tools:
  - type: agent_toolset_20260401
  - type: mcp_toolset
    mcp_server_name: notion
```

The `mcp_servers` entry declares the server with `name: notion` and `type: url`. The `mcp_toolset` entry in `tools` then refers back to it through `mcp_server_name: notion`, the same string as the server's name.